**Am I right that the Craft.io integration for Claude goes beyond tickets and handles goals and initiatives too?**

You are. Craft.io's listing in the Claude marketplace includes a capability named strategy, which aligns tactical work with high-level strategy. It does so by managing four kinds of records in the Craft.io product management platform: portfolios, initiatives, objectives and key results. The last two together are what product teams abbreviate as OKRs. Strategy is one of five capabilities that the listing describes, next to backlog management, specs, feedback triage and execution planning, so ticket-level work and goal-level work are both covered by the same integration.